A tutoring startup's only engineer, Tomás, wants a new container for what his study-helper agent remembers. He also wants a way to see which containers already exist, so he doesn't make a duplicate.

In the beta Memory Stores API of Claude Managed Agents for Amazon Bedrock, such a container is a memory store, which holds memories. Both of his tasks use the same path, and the HTTP method decides the action. POST creates a memory store, and GET lists memory stores:

```
GET  /anthropic/v1/memory_stores
POST /anthropic/v1/memory_stores
```

Tomás sends the GET request first and looks through the stores it returns. If the one he wants isn't there, he sends the POST request. Neither path contains a store ID, since both act on the collection of stores rather than on one of them.